**A migration note says to "replace assistant prefill" for Claude Haiku 5.5. What is prefill, and how do I tell if we use it?**

Prefill means ending the `messages` array of a Messages API request with an assistant turn, so that the model carries on from text you supplied. To spot it, look at the role of the last message your code sends. This pattern is prefill:

```json
"messages": [
  { "role": "user", "content": "List the order's items as JSON." },
  { "role": "assistant", "content": "{" }
]
```

For Claude Haiku 5.5, finish on a user turn instead:

```json
"messages": [
  { "role": "user", "content": "List the order's items as JSON." }
]
```

The change applies whether you come from Claude Haiku 4.5 or an earlier Haiku model.